**What is `add_beta()` for? In my Claude Rust code I already call `client.beta()` and set `.fallbacks(...)`, so it looks redundant.**

It is needed, so leave it in. In the Claude API Rust SDK (the `anthropic` crate), setting a beta field on the params fills in that field only and does not add the matching beta header. You add the header yourself by passing the beta's name to `add_beta()`. For server-side refusal fallbacks, the name is `server-side-fallback-2026-07-01`:

```rust
use anthropic::types::beta::messages::{BetaFallbacksParam, BetaMessageParam, MessageCreateParams};

let params = MessageCreateParams::new("claude-opus-5-6", [BetaMessageParam::user("Hello")], 16000)
    .add_beta("server-side-fallback-2026-07-01")
    .fallbacks(BetaFallbacksParam::Default);
```

The same rule covers other beta fields on these params: pair the field's setter with an `add_beta()` call that names its beta.